**I assumed unknown keys in SKILL.md would just be ignored, but packaging my skill with `package_skill.py` failed. What happened?**

Unknown keys aren't ignored on that path. When `SKILL.md` frontmatter includes a field the Agent Skills spec doesn't allow, packaging or upload fails with a hard error. With Claude Code's `argument-hint` field present, the message reads:

```
Unexpected key(s) in SKILL.md frontmatter: argument-hint. Allowed properties are: allowed-tools, compatibility, description, license, metadata, name
```

The error names the offending key and then lists the six permitted ones. Delete the key it names and try again. This check applies to `package_skill.py` from anthropics/skills, to claude.ai skill uploads and to the Skills API. Claude Code itself accepts `argument-hint`, which is why the same skill can load there and still fail to package.